Tomasz joined an operations team last month and has been asked to run the weekly review meeting. He does not yet know what the company keeps on record, he wants real monitoring data rather than hearsay, and he would like the meeting to follow a consistent shape.

The incident.io connector for Claude speaks to all three needs. Its Claude marketplace listing says users can browse their incident.io catalog, query telemetry from connected observability tools, and run structured operational reviews. Telemetry means the data that monitoring systems collect, and the listing ties these queries to observability tools that are connected. With the connector added via "Add to Claude", Tomasz can browse the catalog to learn what is there, query telemetry for numbers to bring to the meeting, and run the review itself in a structured way.